A developer who has just finished whiteboard features for a Zoom integration moves on to account-level features. By habit he writes permission names with nothing on the end, and then cannot find any of them in the list.

The two areas follow different patterns in the granular OAuth scopes reference of the partner-built Zoom plugin in Anthropic's knowledge-work-plugins repository, which maps Zoom API endpoints to scopes (permission strings). Every Whiteboard Export, File, Import, Project and Settings endpoint lists both an unsuffixed scope and an `:admin` scope, as with `whiteboard:write:export` and `whiteboard:write:export:admin`. The Zoom Account "Accounts" endpoints have no unsuffixed scopes. They use only `account:` scopes ending in `:master` or `:admin`, and every one of them has a `:master` scope. Getting account settings, for instance, lists `account:read:settings:admin` and `account:read:settings:master`, while "Update options" lists only `account:update:options:master`.